REVIEW.md is a file in Anthropic's GitHub repository anthropics/anthropic-sdk-rust that gives code-review instructions for the Anthropic SDK for Rust. It lists what a reviewer should report as "Important", alongside functional bugs, and what a reviewer should not report. A generator writes most of the file. The exception is the section headed "This repository's own rules", which holds the rules for reviewing the repository's hand-written code. A change to any other part of REVIEW.md belongs in the generator.